**Q: I'm new to this. I built a little Bluetooth gadget for Claude's desktop app, but I can't find any setting to connect it. Where do I look?**

The Hardware Buddy BLE bridge, which links Claude for macOS or Windows to maker devices over Bluetooth Low Energy, is off by default. Turning it on takes three steps:

1. Choose **Help → Troubleshooting → Enable Developer Mode**. This adds a **Developer** menu to the menu bar.
2. Choose **Developer → Open Hardware Buddy…** to open the pairing window.
3. Click **Connect**, then pick your device from the scan list.

The first time you use it, the operating system prompts you for Bluetooth permission.